Whether Claude Desktop on third-party (3P) read its configuration can be told from what it displays. Suppose a device has been given a profile or a local configuration. If the app found that configuration but can't use it, the user sees a configuration error. If the app never read it, the home screen doesn't appear, and the user lands on the standard claude.ai sign-in screen instead.